**Declaring a background log watcher in a Claude Code plugin**

To follow an application's error log in the background of a Claude Code session, a plugin declares a monitor as an object with `name`, `command`, and `description`, wrapped in an array:

```json
[{"name": "error-log", "command": "tail -F ./logs/error.log", "description": "Application error log"}]
```

The array has two possible homes. By default it's saved as `monitors/monitors.json`. Alternatively, the manifest can contain it inline or point to a JSON file by path, using `experimental.monitors`, which takes the place of the default file instead of adding to it.